**Which keys to include and omit when Entra is the gateway credential**

An admin who wants the Claude Office add-in to authenticate to a gateway with each user's Microsoft Entra access token must supply three companion keys: `entra_scope`, plus the `graph_client_id` and `entra_sso=1` that the scope brings with it. The manifest builder, `build-manifest.mjs` in the `claude-for-msft-365-install` plugin, enforces the requirement. Two keys do not need to appear. `gateway_auth_header` can be omitted since the value `authorization` is implied, and `gateway_token` would be ignored, with a warning from the script. All of these rules come with the setting `gateway_auth_source=entra`.